An event coordinator, Renée, finds a Slack message proposing a lakeside venue for the annual staff retreat. The message shows a dozen replies beneath it, and she worries that the proposal was changed or dropped further down. One matching line tells her little about how the conversation ended.

The Slack plugin's `find-discussions` command, a partner-built command in Anthropic's knowledge-work-plugins repository, addresses this after its search step. For the most relevant search results, it instructs Claude to call the `slack_read_thread` tool and fetch the full thread conversation, which is the original message together with its replies. The stated purpose is to "capture the complete discussion context."

This step applies to the most relevant results. If the venue message is among them when Renée runs the command on the retreat venue, Claude is told to read the whole thread.